On the first day of a pilot, a mobile developer notices something uneven. Asked in Slack to install a project's dependencies, Claude does it without any network setup. Asked to download a file from a partner's website, it is blocked.

The pattern comes from the default network reach of Claude Tag, Claude working in Slack on Team and Enterprise plans. Its environment layer, which sets what sessions can reach on the network, starts at the Trusted access level. Trusted access is a documented set of package registries and developer hosts, so packages from a registry in that set install, while the partner's site matches nothing and is blocked.

To reach more, add a domain entry for the host to an access bundle, or pin an organization-shared environment with a more permissive level, created from the Cloud environments page in Organization settings.